Separating workspace setup from model access is possible with IAM on Claude Platform on AWS. A deployment role that should manage workspaces but never call a model receives only five workspace actions, each prefixed with `aws-external-anthropic:`. They let it create (`CreateWorkspace`), read (`GetWorkspace`), enumerate (`ListWorkspaces`), change (`UpdateWorkspace`) and archive (`ArchiveWorkspace`) workspaces. Allowed on `Resource: "*"`, these actions form the provisioning-automation policy for CI/CD roles, which leaves inference out entirely.